**Is there working TypeScript code for the MCP change that loosens tool schemas? I'd rather try it than read a proposal.**

Yes. SEP-2106, the Model Context Protocol (MCP) proposal created on 2026-01-06 and now at Final status, has a reference implementation in the TypeScript SDK. It demonstrates the loosened type restrictions on a tool's `inputSchema`, `outputSchema` and `structuredContent`.

The code is on the GitHub branch `olaservo/typescript-sdk@sep-834-v1x`, and the npm package is `@olaservo/mcp-sdk@1.25.2-sep834.4`. Both names contain 834, which matches the number of the GitHub issue (#834) whose discussions the proposal builds on.

SEP-2106 is preserved as a historical record of the design as accepted, so it doesn't reflect later protocol changes. The current MCP specification and its changelog hold the authoritative requirements.